**Will unpausing a deployment replay the runs it skipped?**

*My daily scheduled deployment in Claude Managed Agents has been paused for five days. I'm expecting five catch-up sessions the moment I resume it. Should I brace for that?*

No catch-up happens. In Claude Managed Agents (beta), UnpauseDeployment resumes a paused deployment from the next occurrence on its cron schedule, and there is no backfill:

```
POST /v1/deployments/{deployment_id}/unpause
```

The five firings that fell inside your pause stay skipped, and the schedule picks up at its next due time. If you want a session sooner than that, trigger a manual run with `POST /v1/deployments/{deployment_id}/run`. From the Python or TypeScript SDK, resume with `client.beta.deployments.unpause`.